**When Claude Code began keeping memories on its own**

Automatic recording and recalling of memories while Claude works was introduced to Claude Code on February 5, 2026. That same day's release also announced a new model for Claude Code users, Claude Opus 4.6. Anyone tracing either the memory behavior or the arrival of Opus 4.6 will find both in version 2.1.32.